Hana manages a family restaurant and is in a hurry. Two receipts are still missing, and she wonders whether the month's files can be generated without stopping to ask her anything.

They can't. The month-end-prep skill in Anthropic's Small Business plugin tells Claude always to pause at Step 6, the owner sign-off, before producing outputs. Claude summarizes the flags and asks: "Ready to write the P&L summary and export the close packet?" Unresolved flags must be acknowledged or explicitly skipped. Hana can acknowledge or skip the two receipts and confirm, and the work continues.

A separate approval gate limits what the output holds. Claude is told never to reproduce per-person pay, SSNs or bank numbers in the close package beyond the journal totals, so the restaurant's payroll appears as totals and not as individual cooks' wages.